**A slow tool inside the event loop**

A report generator that takes minutes, called directly from the loop that reads session events, stops that loop from seeing new calls until it returns. Moving the work to the background lets reading continue. That move has a consequence: two calls may now touch the same file, connection or variable simultaneously, so each shared resource needs a guard such as a lock. Both practices apply to clients of Claude Managed Agents sessions that were created with async tools enabled.